Ravi maintains an operations dashboard for an e-learning company. After his code changes a workspace's cap, it makes a second call just to redraw the edited row, and he has started writing a separate parser for the update's reply. Neither step is needed with the Claude API's Set Workspace Rate Limits endpoint, `POST /v1/organizations/workspaces/{workspace_id}/rate_limits/{rate_limit_id}`. It returns a `WorkspaceRateLimit` object: the targeted rate-limit group's entry with the request already applied.

That entry has the same shape that `GET /v1/organizations/workspaces/{workspace_id}/rate_limits` returns, so Ravi can reuse the parser he wrote for entries from the `GET` call and redraw the row from the `POST` response. The response covers the one group he targeted. Since changes take effect within about an hour, the dashboard can show a new value before it is enforced.